**A `400 Bad Request` caused by mismatched MCP versions**

One reason a Model Context Protocol (MCP) server returns `400 Bad Request` over HTTP is that the request states two different protocol versions. SEP-2575 ("Make MCP Stateless", created 2025-06-18) has HTTP clients send the version twice, once as a header and once in the payload's `_meta` field, and obliges the server to answer 400 when they disagree, with a reference to SEP-2243. The two places to compare are the `MCP-Protocol-Version` header and the `_meta` key `io.modelcontextprotocol/protocolVersion`. This Final SEP records the accepted design only, and the current specification covers any later changes.